**Getting hold of the caption controller in a Windows Zoom meeting app**

Before a Windows app built on the Zoom Meeting SDK can work with captions or live transcription, it needs the object that controls them. The Zoom plugin's captions example, kept under `partner-built/zoom-plugin` in anthropics/knowledge-work-plugins, asks the meeting service (`IMeetingService`) for that object. A null result stops setup with the message "Failed to get caption controller". The pointer has the type `IClosedCaptionController*`, and the call that supplies it is `meetingService->GetMeetingClosedCaptionController()`.

```cpp
g_captionController = meetingService->GetMeetingClosedCaptionController();
if (!g_captionController) {
    std::cerr << "Failed to get caption controller" << std::endl;
    return;
}
```